**Automatic triage and resolution of on-call incidents**

On-call incidents can be triaged and resolved automatically by custom agents that Site Reliability and DevOps teams build. This claim appears under "Automate incident response" in Chapter 02 of Anthropic's guide to scaling agentic coding across an organization. There it is one of four examples of what teams can do with agentic coding tools, which the guide defines as AI systems acting as autonomous coding agents.